**Claude Code keeps asking me to approve hosts when a sandboxed command goes online. Can I approve some ahead of time?**

Yes. List them in `sandbox.network.allowedDomains` in a Claude Code settings file. That key pre-allows domains for outbound traffic from commands running in Claude Code's sandbox, and the sandbox stops prompting for anything on the list. Its value is an array of strings. Each string is a domain, a wildcard pattern, or an IP literal, and it can end with an optional `:port` suffix.

```json
{
  "sandbox": {
    "network": {
      "allowedDomains": ["github.com"]
    }
  }
}
```

By default the key is unset. In that state nothing is pre-allowed through it, and your permission mode decides what happens to each new host a command tries to reach.